A county library system's developer assumes that Claude's Slack configuration works like a simple stack of overrides, where the most specific value always replaces everything above it. He plans to explain it that way to branch managers.

Claude Tag, which is Claude working as a teammate in Slack, keeps settings at three levels. At the top are the organization's Slack defaults, which live in claude.ai. Each Slack workspace inherits from those defaults, and each Slack channel inherits from its workspace.

His single rule does not describe the behavior, because every setting has its own inheritance rule. A channel's instructions, for example, add to its workspace's instructions. When working with the Claude Tag API, a beta for Claude Enterprise organizations, he should check the rule for each setting individually.